The "Crawl Coverage Snapshot" is a part of the macOS Reference Map, a file in the partner-built Zoom plugin for Claude (anthropics/knowledge-work-plugins repository). It records how many pages of Zoom's documentation for the Meeting SDK for macOS were captured in a crawl. The snapshot gives two counts: `45` docs pages and `528` API reference pages.